`client.messages.create` in the Claude Python SDK accepts a `tool_choice` dict that can limit `claude-opus-5-6` to at most one tool call per response. Type `auto` still lets the model answer in plain text. Here `tools` and `messages` hold the same tool definitions and conversation as a standard tool use request, and only the `tool_choice` line is new.

```python
client = Anthropic()

response = client.messages.create(
    model="claude-opus-5-6",
    max_tokens=1024,
    tools=tools,
    tool_choice={"type": "auto", "disable_parallel_tool_use": True},
    messages=messages,
)
print(response.content)
```